# Choosing the credential that Claude Desktop on 3P sends to your gateway

When Claude Desktop on third-party (3P) uses a self-hosted LLM gateway as its inference provider, the app attaches a credential to its model requests. There are three kinds, and the right one depends on what your organization already runs.

**Are you running a proof of concept, or does your gateway already issue per-team keys?** Use a static API key. You generate it in the gateway, and devices need no preparation. Keep in mind that the key is a long-lived secret, distributed in the managed profile as `inferenceGatewayApiKey`.

**Do you need to know which user made a request, or to apply your identity provider's rules?** Use single sign-on. It gives per-user attribution and brings in enforcement such as MFA and conditional access. Each person signs in at the identity provider with their own work account, and you configure the gateway to check the signature, audience, and issuer of the token that the app sends. Single sign-on has its own setup procedure, which replaces the standard step of configuring the app.

**Is there already tooling that obtains a gateway credential?** Use a credential helper. The setting is `inferenceCredentialHelper`, and the helper is an executable that prints the credential to stdout at runtime.

The choice also affects what users see about their limits. A gateway may optionally implement `GET /api/oauth/usage`, which lets users view their own limits and receive a notice when they approach one. That endpoint isn't used with a static API key, so if visible limits matter to you, the static key is the wrong choice.